**Does auto-pagination work with Anthropic's async Java client? I expected to for-each over it like the blocking version.**

It works, but you subscribe instead of looping. In the Anthropic Java SDK, `client.async().messages().batches().list()` returns a `CompletableFuture<BatchListPageAsync>`. Once that future completes, calling `autoPager()` on the page gives an `AsyncStreamResponse`, which delivers items across all pages to the callback that you pass to `subscribe`:

```java
import com.anthropic.models.messages.batches.BatchListPageAsync;
import java.util.concurrent.CompletableFuture;

CompletableFuture<BatchListPageAsync> pageFuture = client.async().messages().batches().list();

pageFuture.thenAccept(page -> page.autoPager().subscribe(batch -> {
    IO.println(batch);
}));
```

Each `batch` is a `MessageBatch`, and further pages are fetched automatically. On a JDK earlier than 25, swap `IO.println` for `System.out.println`.